Dmitri approves merges for a blogging platform and rejects any security change that arrives with a new subsystem or no tests. The completion checklist of the Default Attack Surface Reduction stage, in the attack-surface-analysis skill of the Claude Security plugin for Claude Code, addresses both concerns. A gate is a patch that restricts reachable but unused code. Each one must either fix an ordering itself, such as checking configuration before parsing, or use the platform's smallest native always-on mechanism, and none may bring a framework of its own. The skill's reason is that smaller gates are easier to review and adopt. Gate patches must be drafted and adversarially reviewed. A regression suite covering all basic default functionality arrives as regression.patch, with instructions for running it. Nothing is run during the stage, so every gate is reported as unverified.